List Connector RBAC Roles, an endpoint of the beta Claude Connectors API for Claude Enterprise organizations, accepts two types of credential. The first is an Admin API key that has either the `read:connectors` scope or the `read:org_audit` scope. The second is a Compliance Access Key with the `read:compliance_org_data` scope, which the endpoint accepts only while the Compliance API is enabled.